When Anthropic has verified a developer's identity, that developer's plugins can appear in the Claude marketplace under the Verified developer tier. One plugin carrying this tier is Docling MCP, an MCP server for document processing and analysis made by the Docling team. Its marketplace page shows "Verified" in the developer tier field, a label that concerns the identity of the plugin's developer.